**Why does the timestamp differ on every response?**

*Beginner here. I called the Compliance API's Security posture endpoint twice in a row, and this field changed although the controls looked identical:*

```json
"evaluated_at": "2027-02-09T09:00:02.417305Z"
```

*Did something get updated in between?*

The new timestamp alone doesn't indicate an update. `evaluated_at` holds the time of your call, which is when the endpoint evaluated every security control for the organization. Each call runs its own evaluation, so each response carries its own time. When you compare two responses for differences, leave that field out and compare the entries in `controls`. Bear in mind too that a change from the last few minutes before `evaluated_at` might not show in that response.